Just Listed, a plugin for Claude, is built around real estate listing videos, but video is not its only output. It also writes two kinds of text: the listing description and social posts. Someone using the plugin to turn photos and clips into a listing video can therefore get the written description and the social posts from the same plugin.